For customer-managed encryption keys (CMEK) on Claude Platform and Claude Platform on AWS, Anthropic's advice is to start with a new workspace. The reason is timing. When your key is attached before the workspace has received any request, it takes effect with the first one. A workspace that is already in use may wait as long as a day, and whatever is written during that wait stays under Anthropic's key instead of yours.